Someone troubleshooting a `404` while deleting an organization webhook endpoint through the Claude API has two questions to ask. Did the request include `anthropic-beta: webhooks-2026-10-07`? Has Anthropic enabled organization webhook endpoints for this particular organization? If either answer is no, the status is `404`. Both conditions apply to the beta method named Delete Organization Webhook Endpoint, reached at `DELETE /v1/organizations/webhooks/{webhook_endpoint_id}`.